**Claude Code says `CLAUDE_CODE_SKIP_PROMPT_HISTORY` is set, but I never set it! Where did it come from, and will unsetting it save this conversation?**

The variable can reach a session without you typing it: a shell profile, a wrapper script, or a parent process may have exported it. A session that starts with it set gets no transcript or prompt history, so `--resume` will not find it.

Remove the variable from the shell or script that launches `claude`, then start a new session. Unsetting it doesn't rescue the conversation you're in, because Claude Code doesn't save the current session's messages retroactively.